Between two tasks in Cowork, Gareth, a project coordinator, gets a card asking how he uses Claude. He assumes it is vendor market research and starts drafting a feature request addressed to Anthropic.

He has the audience wrong. The card is a Claude survey, and surveys run under the name of the user's own organization. The card displays that name and explains that answers go to the organization's admins, not to Anthropic. Surveys are treated as the organization's data, so Anthropic accesses them only as necessary to operate the service. Gareth should write for his own company's admins, who can read written responses in the results and export them with each respondent's email.

Surveys are in beta for Claude Enterprise plans. Organizations using customer-managed encryption keys (CMEK) can't use them during the beta.